**Q: Switched a bar chart to log scale and my smallest bar vanished. Does the claude-tag-data-viz plugin have a fix?**

It does. The plugin's graphing skill lists this among its gotchas: on a log scale, a bar whose value equals the axis minimum gets zero height, which is why it seems to disappear. The skill's helper library, `chartkit`, includes `log_floor(values)`, which gives a lower bound one decade down, a decade being a factor of ten on the log axis. With the axis starting there, the smallest bar has room to show. For interactive charts built with Recharts, the skill adds that log-scaled data needs an explicit `domain` on the YAxis, since Recharts y domains default to starting at zero.